OpenTelemetry export, Anthropic's beta for tracing Messages API requests and Claude Managed Agents sessions, draws its spans from two places. A span is one unit of a trace. The first place is the Claude SDK, which emits spans. The second is the API itself, whose spans a user gets by adding an OpenTelemetry destination in the Claude Console.